Tired of confirming cleanup steps, a build engineer added an allow rule for his delete commands in Claude Code and wrote a `PreToolUse` hook that returns `"allow"`. One command, an `rm` aimed at the working directory itself, still isn't approved by either of them.

Nothing is misconfigured. Claude Code classifies that command as a critical-path removal: an `rm` or `rmdir` whose target it recognizes as a critical path, meaning a protected directory such as the filesystem root, the home directory or the working directory. An allow rule can't approve such a removal, and neither can a `PreToolUse` hook returning `"allow"`. This holds even in the permission modes that skip other prompts.

What Claude Code then does with the recognized removal depends on the session's permission mode, the setting that determines which actions Claude can take without asking first.